Subframe, the visual design plugin in the Claude marketplace, can export designs as files. The unit of export is either a page or a component, and three formats are available: PNG, JPG and PDF. The plugin's listing gives the purpose of exporting as sharing the design with someone else.